Every spring, a youth soccer league's administrator retypes hundreds of paper registration sheets into a database, then squints at bar graphs of field usage that the city sends as pictures. A parent who writes software has offered to automate both chores.

Both are typical jobs for Claude's vision feature, available on every Claude model: extracting content from forms and interpreting charts. The parent sends each scan or graph to the Messages API as an `image` content block, followed by text saying what to pull out, since an image-then-text order works best.

For tips and best-practice techniques on these two tasks, there is the multimodal cookbook recipe at https://platform.claude.com/cookbook/multimodal-getting-started-with-vision. Example calls involving images are in the Messages API reference at https://platform.claude.com/docs/en/api/messages/create.

Scans should be clear, with legible text. Low-quality, rotated, or very small images under 200 pixels can lead to mistakes, so the administrator should review the results.